**Q: I believe I can put GitHub context variables directly in the `prompt` of Claude Code Action v1.0. Is that right, and is there a preferred layout?**

That is right. The migration guide for Claude Code Action (anthropics/claude-code-action) says GitHub context variables, the `${{ github... }}` expressions in a workflow file, can be accessed in the v1.0 `prompt` input. For consistency, it recommends the standard `REPO:` and `PR NUMBER:` format:

```yaml
prompt: |
  REPO: ${{ github.repository }}
  PR NUMBER: ${{ github.event.pull_request.number }}

  Review this PR for security issues
```

The guide's examples put these two lines first, followed by the instructions. For PR reviews, it also says to always include the repository and PR context in the prompt, so that Claude knows which PR to review.